# Reviewer briefing: hand-written code in `@anthropic-ai/sdk`

This briefing covers points to check in a pull request that touches hand-written code in anthropics/anthropic-sdk-typescript. All of them come from the repository's `CLAUDE.md`, which collects the things reviews most often come back to.

**Redundant validation.** The SDK should not validate what the API validates. Re-checking the tool input the model sent against its schema is the stated example. A path outside the working directory is different: the API never sees it, so a client-side check covers it. `AgentToolContext.maxFileBytes` is a configurable cap.

**Retries.** A retry loop that differs from the client's is a common mistake. Look for delays randomized with `jitter` and capped with either `backoff` or `Math.min`.

**Abort listeners.** These can leak. `makeCleanup` in `src/internal/request-signal.ts` builds its listener in a separate function, the same way `_makeAbort` does. Controllers should be linked with `linkAbort`, and the cleanup function that it returns has to be called.

**Unconvertible content.** Code that silently converts such content to text should instead throw a typed error the caller can catch, as `UnsupportedMCPValueError` does.

**Logging and deprecations.** Inside middleware, logs go through `ctx.logger`. The first word of a deprecation message is `Anthropic:`.

**Names.** "Middleware" has no plural here. A list of them is still `middleware`, as in the client's `middleware` option and `applyMiddleware`, and `middlewares` is never used. Identifiers follow API terms such as `tool`, `input_schema` and `run`. A factory for a versioned tool takes a date suffix, as `betaAgentToolset20260401` does.